**Direction-specific firewall rules for Anthropic ranges**

A firewall rule for Anthropic traffic applies to one direction only. The inbound range `160.79.104.0/23`, which your network connects to for the Claude API, Claude Console and claude.ai, is part of the outbound range `160.79.104.0/21`, from which Anthropic sends requests to your systems. The nesting is intended. It doesn't merge the rules, though: traffic going to Anthropic and traffic arriving from Anthropic each need a rule of their own where the firewall restricts them.